Meeting notes from a Claude-based assistant must capture every action item, read well and stay short. The founder's instruction is to catch more action items without spending more, and the developer has that written only on a sticky note.

Claude Platform's hill-climbing workflow (`/claude-api hillclimb`), which tunes an app over rounds against a fixed eval, records both the measures and the aim in `_state.json`:

```json
{ "goal": {"target": "pass", "direction": "higher", "hold": ["cost_usd"]},
  "metrics": [
    {"id": "pass",      "kind": "binary", "label": "Pass"},
    {"id": "quality",   "kind": "judge"},
    {"id": "verbosity", "kind": "float",  "better": "lower"}
  ] }
```

`metrics` declares measures of different kinds, and the first `binary` one (otherwise `metrics[0]`) is the report's headline. `goal` names the target, its direction and what must hold, so the best round is picked against it. The file also needs the split ids, `train_ids` and `test_ids`.